Does this session need one exact version of its agent? The answer picks the variant that Go code fills in when it starts a Claude Managed Agents session through the Anthropic Go SDK. If a specific version is required, the typed variant `OfBetaManagedAgentsAgent` is the one to set (named `OfBetaManagedAgentsAgents` up to and including SDK 2.16.0). If not, a plain ID string does the job, and it goes into `OfString` on `anthropic.BetaSessionNewParamsAgentUnion`:

```go
agentRef := anthropic.BetaSessionNewParamsAgentUnion{
    OfString: anthropic.String(agent.ID),
}
```

That value is then assigned to the session's `Agent` field.